The in-house developer at a real estate agency is adding live video walkthroughs to the agency's Flutter app. He has initialized the Zoom Video SDK and registered his event listener, and now he needs the step that actually puts an agent and a buyer into the call.

In the workflow recommended by the Zoom plugin, a partner-built Claude plugin in Anthropic's knowledge-work-plugins GitHub repository, that step is the third of six: join the session with a signed token. The call takes a join configuration:

```text
joinSession(joinConfig)
```

The join uses a signed token, so his plan for this step has to include one along with the call. The plugin places `joinSession(joinConfig)` after `initSdk(initConfig)` and after registering `ZoomVideoSdkEventListener`, both of which he has done. Starting audio, video and share flows through helpers comes next.